**Starting Claude's answer for it can return a 400**

Some applications write the first words of Claude's response themselves so that the model continues from there. Sending such a request to Claude Opus 5.6 may end in a 400 error instead of a completion. The technique is called prefill, and Claude Platform lists it among the settings that can cause that error for `claude-opus-5-6`. The relevant rules are at https://platform.claude.com/docs/en/models/opus-5-6/migration-guide#request-requirements.